# Organization Members and Workspace Members Compared in the Claude API

The Claude API has two families of endpoints for members. One works on the organization as a whole, under `/v1/organizations/users`. The other works on a single workspace, under `/v1/organizations/workspaces/{workspace_id}/members`. Both families identify an individual by `user_id`.

| Task | Organization member | Workspace member |
|---|---|---|
| List | `GET /v1/organizations/users` | `GET /v1/organizations/workspaces/{workspace_id}/members` |
| Retrieve one | `GET /v1/organizations/users/{user_id}` | `GET /v1/organizations/workspaces/{workspace_id}/members/{user_id}` |
| Update | `POST /v1/organizations/users/{user_id}` | `POST /v1/organizations/workspaces/{workspace_id}/members/{user_id}` |
| Take out | `DELETE /v1/organizations/users/{user_id}` | `DELETE /v1/organizations/workspaces/{workspace_id}/members/{user_id}` |

## The organization column

List Users returns the organization's members, and Get User retrieves one of them by user ID. Update User changes a member's organization role. Remove User removes the member from the organization.

## The workspace column

These endpoints are named List Workspace Members, Get Workspace Member, Update Workspace Member and Delete Workspace Member. Their paths always include a `workspace_id`, so each request names the workspace that it concerns.

The workspace family also has a creation endpoint. Create Workspace Member is a `POST` to the same path that lists the members:

```
POST /v1/organizations/workspaces/{workspace_id}/members
```

## Telling the two POST requests apart

Under `members`, a `POST` to the collection path creates a workspace member, while a `POST` to a path that ends in `{user_id}` updates an existing one.